**Why both sessions ended up on the same iPhone**

Tomasz, a freelance developer, pastes "test this on iPhone 17" into two side-by-side Claude conversations about a client's gym booking app. Both end up driving one simulated phone.

That is how parallel sessions behave with the iOS Simulator pane in Claude Code Desktop. When a prompt names a simulator, Claude uses it even if another session is already using it. To give each session its own device, Tomasz names a different one in each prompt, such as iPhone 17 in the first and iPhone 17 Pro in the second.

The pane, a public beta on macOS, comes with Pro, Max, Ultra, Team, and Enterprise plans. Enterprise organizations with a HIPAA configuration enabled and users of a third-party provider don't have it.